Finding why a general ledger (GL) record and a subledger record disagree takes both records and a comparison of them. In Anthropic's GL Reconciler agent plugin for Claude for Financial Services, the order is fixed: fetch the GL side first, fetch the subledger side second, and diff their attributes third. This three-step sequence is the trace path defined in the break-trace skill, kept in the `anthropics/financial-services` GitHub repository.